# Reference: building blocks for a tool in a Claude Code mod

A mod, an extension shipped in a Claude Code plugin, can register its own tool with `$.tool.register`. The table lists what Claude Code 2.1.333 (November 30, 2026) added for describing such a tool and for doing its work.

| Area | Addition | Purpose |
|---|---|---|
| Registration | Traits | Read-only, concurrency-safe, destructive, runs code, a search hint, a when-to-use line and a display title |
| `tool.run` answer | `content` | Gives Claude text and image blocks for the tool call |
| `tool.run` answer | `isEnd` | Ends the turn after the tool call |
| Files | `$.fs.remove`, `$.fs.rename`, `$.fs.copy` | New file operations |
| Files | `$.fs.write` | Gained byte writes |
| Processes | `terminal`, `sandbox` | New options on `$.process` |
| Model calls | `schema` on `$.model.complete` | JSON replies |
| Model calls | `thinking` on `$.model.complete` | Extended thinking |
| Model calls | `$.model.stream` | A completion read piece by piece as it is written |
| Exit | `$.session.waitUntil` | Registers work to wait for at exit |

Two details do not fit in the table. Results of `$.model.complete` began naming the model that answered. The wait from `$.session.waitUntil` applies to `claude -p` and SDK runs, and it lasts up to 30 seconds.

As an example of how the rows combine, a tool that deletes files with `$.fs.remove` fits the destructive trait, while one that only inspects files fits the read-only trait.